The `yaml` value of `--format` has a particular use with `stream` commands in the Anthropic CLI (`ant`): it shows a live stream's events as they arrive. The condition is that `-r` (`--raw-output`) is left off.

```
--format yaml
```

This advice is for watching events yourself. Scripts should read streams as `jsonl` instead, because the `yaml` form of streams changes to one YAML list in `ant` 2.17.0.